The `low` effort setting, where effort is the Claude Platform control that trades cost for intelligence, brought Claude Opus 5.5's token use below that of the smaller Claude Sonnet 5.5 at its default, `high`. Across Anthropic's 478-problem SWE-bench Pro coding subset, Opus 5.5 at `low` generated a little over half of Sonnet 5.5's output tokens per task. Its cache reads, the prompt tokens served from the prompt cache, came to a little over a third of Sonnet 5.5's.